**Q: How do I unlink a Slack workspace from our Claude organization?**

You revoke the pairing, which is the link that lets `@Claude` (Claude Tag) run in that workspace:

1. Go to **Claude's access > Channels > Slack**.
2. On the **General** tab, find the workspace under **Connected workspaces** and click **Disconnect** on its row.
3. Type the workspace's name as confirmation, then click **Disconnect**.

Be sure first: disconnecting makes Anthropic delete that workspace's Claude data, and there's no undo.

If **Enable Claude Tag in Slack** is currently off, look for the same list of workspaces under **Claude Tag in Slack** in Claude Tag admin settings.